**`url_sources.client_tool_results`**

`client_tool_results` is a read-only attribute in the `anthropic_beta_agents` data source of the Anthropic Terraform provider. It says which custom tools' results contribute URLs that the agent's `web_fetch` tool may fetch. The attribute is found at:

```
items.tools.agent_toolset_20260401.configs.web_fetch.url_sources.client_tool_results
```

When it has not been set, the value is null, and a null value allows the results of every custom tool to contribute URLs.